**Why MCP tools load on demand with some models and upfront with others**

Run Claude Code with Claude Sonnet 4, Claude Opus 4, Claude Haiku 4.5, or a newer model, and MCP tools are held back until a task calls for them, with no setup on your part. Switch to an older model and all tool definitions enter the context upfront, even with `ENABLE_TOOL_SEARCH=true` set. Google Cloud's Agent Platform sets the bar at Opus 4.5, Sonnet 4.5, or Haiku 4.5. The on-demand behavior is called tool search.